# Support desk note: when a teammate can't send Claude Code feedback

When someone reports `Couldn't send feedback` from the `/feedback`, `/bug`, or `/share` dialog, ask for the rest of the message and for their Claude Code version.

**Sign-in.** The continuation `: not signed in. Run /login, then retry.` states its own fix. The person runs `/login` and submits the report again.

**Credentials.** Two continuations mean that the credentials were turned down: `: the sign-in this session uses is not allowed to send feedback` and `: the server did not accept the credentials this session uses`. Have the person type `/status` at the Claude Code prompt, which reveals the login, token, or API key that the session sends.

**Organization.** A sentence about the organization after the colon is a refusal by the organization. Examples are `Feedback has not been enabled for your organization.` and `Feedback collection is not available for organizations with custom data retention policies.` Tell the person that for the next seven days `/feedback` may reply that the organization's policy has disabled it.

**Version.** Before v2.1.281, a Remote Control **Stop** or an urgent cross-session message that arrived with the dialog open made every following send fail. Anyone still on such a version should close the dialog, reopen it, and send again.

**Persistent failures.** If sends continue to fail with a timeout, an unreachable service, a server status, or no stated reason, direct the person to github.com/anthropics/claude-code/issues. Remind them that the issues there are public and that code, transcripts, and other confidential material must stay out.